The Skills workflow on the Claude API (beta) has four steps in the Claude Cookbook tutorial of October 14, 2025, whose Python example uses `claude-sonnet-4-6`. A Skill is a package of instructions, code and resources, such as `xlsx` for Excel files. First, Claude receives the request with the skill loaded. Second, it uses code execution to create the file. Third, the response includes a `file_id` for the created file. Fourth, the developer downloads that file with the Files API, which requires the `files-api-2025-04-14` beta flag.